**Q: I've got a Pinecone key and I'm following along with the Claude LangChain agent notebook. What's the code for actually connecting?**

Import the `Pinecone` class and pass it your key. The Claude Cookbook tutorial "Claude RAG agents with LangChain v1" (March 14, 2024) does it like this in Python:

```python
from pinecone import Pinecone

# configure client
pc = Pinecone(api_key=PINECONE_API_KEY)
```

Notice that the install name and the import name differ. The notebook installs `pinecone-client==3.1.0`, while the import comes from `pinecone`. `PINECONE_API_KEY` is the variable where you stored your free Pinecone key. The `pc` client is then used to create and connect to the index, Pinecone being the vector database that stores the tutorial's Voyage AI embeddings.